At https://platform.claude.com/docs/en/about-claude/model-deprecations, Claude Platform publishes "Model deprecations", the page for checking where a Claude model stands in its lifecycle and what Anthropic has committed to about retiring it. Claude Fable 5.1 shows what these two values look like. Its lifecycle status is Active (legacy), meaning that it is still available although Claude Fable 5.2 is the current Fable model. Its retirement commitment is "not sooner than September 1, 2027".